Priya owns her startup's Claude Team account. She likes the annotated diffs and design comparisons that Claude Code publishes as web pages, but she wants to stop those pages from pulling fresh data out of connected tools every time someone opens them. She assumes she has to shut off page publishing entirely.

She doesn't. The pages are artifacts, and the requests they make for live data through MCP connectors are connector calls, which have their own setting. On Team and Enterprise plans, an Owner goes to **Organization settings > Capabilities** in claude.ai and uses the **Enable artifact connectors** toggle. It is separate from the **Artifacts** toggle under **Organization settings > Artifacts**, which turns artifacts themselves on or off. Priya leaves **Artifacts** on and turns **Enable artifact connectors** off. That toggle also governs connector calls from artifacts created in claude.ai conversations.